Every night, a script for a real estate brochure service is supposed to inventory all its stored files, but it makes one list request and stops. The Claude Files API list endpoint returns one page at a time, so the script has to continue. Each response includes `next_page`, a cursor: a value that marks where the following page starts. Passing that cursor back as the `page` parameter fetches the next page.

The names differ by direction. The script reads `next_page` from the response and sends it as `page` in the following request. Each page holds up to `limit` files, 20 by default and at most 1,000. A developer using the SDK has a shortcut: a call such as `client.files.list()` in Python returns the first page, and the SDK provides auto-pagination helpers for the rest.